**Q: We started with sessions saved on local disk and have now set up a remote store for our Python agent. Do the old sessions have to be left behind, or can they be moved over?**

They can be moved. Version 0.1.65 of the Claude Agent SDK for Python added `import_session_to_store()`, which replays a local on-disk session into any `SessionStore` adapter. It was added to enable exactly this migration from local storage to remote stores.

`SessionStore` is the SDK's protocol for session storage backends, so the destination can be whichever adapter you use, including one you wrote yourself. The function replays a session, so apply it to each local session that you want in the remote store.